`initial_events`, the array that seeds a new Claude Managed Agents (beta) session with events, has two constraints for outcomes (goals graded against a rubric). It may hold no more than one `user.define_outcome` event, and that event must include a `rubric`. Breaking either constraint returns a 400. The rejection applies to the whole create request, not only to the offending entry. So an array with two outcome events fails, and so does an array whose single outcome event has a `description` but no rubric.